**I read that Enterprise Frontier Safeguards is free. So zero budget needed?**

Free from Anthropic, yes, but plan for cloud spend. Enterprise Frontier Safeguards (EFS), in beta on Claude Models on Google Cloud (Anthropic managed), needs your own storage bucket, and your cloud provider bills you for:

- storage
- reads and writes
- key operations
- any applicable network transfer

The last item is easy to overlook. Anthropic reads and writes your bucket from its own regions, and that can affect what you pay for network transfer. Choose the cloud account and region for the Google Cloud Storage bucket before you begin setup.